**Q: If I pull client information into Claude through the Schwab Advisor Services connector and the answer turns out to be wrong, who was supposed to catch it?**

The user was. The listing for the Schwab Advisor Services connector warns that "AI-generated outputs may be inaccurate or incomplete" and tells users, "You are solely responsible for reviewing and verifying all responses and information." The warning covers two kinds of failure: an output can contain an error, or it can leave something out. An advisor who asks Claude about a client's positions or transactions before a meeting therefore needs to check the response before relying on it.